**Tool reference for NumbersGame MCP Square**

NumbersGame MCP Square (Numbers Game – Square) is a plugin in the Claude marketplace. Accounting firms use it from Claude to record each client's Square point-of-sale activity in that client's QuickBooks Online or Xero books and to manage the client's Square invoices and subscriptions. It supplies 24 tools, all carrying the prefix `square_`. Sorted by the subject that each name indicates, they fall into three groups of seven, seven and ten.

| Subject | Tools |
|---|---|
| Onboarding, setup and status | `square_onboarding_assess`, `square_setup_accounts`, `square_status` |
| Locations, catalog and revenue mappings | `square_list_locations`, `square_list_catalog`, `square_get_revenue_mappings`, `square_remove_revenue_mapping` |
| Period summaries | `square_propose_period_summary`, `square_book_period_summary`, `square_reverse_period_summary` |
| Payouts | `square_list_payouts`, `square_get_payout_breakdown`, `square_book_payout` |
| Tie-out | `square_tie_out` |
| Customers and orders | `square_search_customers`, `square_create_customer`, `square_search_orders` |
| Invoices and aging | `square_ar_aging`, `square_search_invoices`, `square_create_invoice`, `square_cancel_invoice` |
| Subscriptions | `square_list_subscription_plans`, `square_list_subscriptions`, `square_cancel_subscription` |

The first two rows make up the first group of seven, which concerns the Square account and its setup. The next three rows form the second group of seven, covering period summaries, payouts and tie-out. The final three rows hold the ten tools for customers, invoices, orders and subscriptions.

Period summaries have three tools, named with the verbs propose, book and reverse. Payouts also have three, named with list, get and book. The verb search appears three times, for customers, invoices and orders, and the verb cancel appears twice, for invoices and subscriptions.